Short-lived identity tokens, issued by an identity provider that you run or choose, can serve as a workload's proof of identity to the Claude API. The tokens come from your provider rather than from Anthropic. As one example, SPIRE (the open-source reference implementation of the SPIFFE workload identity standard) issues a signed JSON Web Token called a JWT-SVID on demand, and the workload exchanges it with Anthropic for an access token. This way of authenticating workloads to the Claude API is named Workload Identity Federation, abbreviated WIF.